To record every group that his automation creates in a Claude Enterprise tenant, a data engineer at an insurance company is designing a database table. He needs the list of values that come back after each creation.

The Create RBAC Group endpoint of the Claude API, `POST /v1/organizations/rbac_groups`, returns an `RBACGroup` object with seven fields:

- `type`, which is always `"rbac_group"`
- `id`, the ID of the group
- `created_at`, when the group was created
- `name`, the group's name
- `role_ids`, the attached RBAC Role IDs, or `null` when role data was temporarily unavailable
- `source_type`, either `"direct"` or `"scim"`
- `updated_at`, when the group was last updated

Because names are not uniqueness-enforced, `id` is the better key for his table. The RBAC Groups API serves Claude Enterprise organizations only.